**Q: We're on Claude Sonnet 4.6 with `budgetTokens` in Java. A colleague insists it was removed. Who's right, and should we touch it?**

Your colleague is thinking of later models. On Claude Sonnet 4.6 and Claude Opus 4.6, `ThinkingConfigEnabled` with `budgetTokens(N)`, the fixed token budget for thinking, is deprecated rather than removed. Removal, with a 400 if the budget is sent, applies to Claude Opus 4.7+, Claude Sonnet 5+ and Fable / Mythos 5/5.1/5.2.

You should still change it. Adaptive thinking, where Claude decides when and how much to think, is the mode to use on both 4.6 models:

```java
.thinking(ThinkingConfigAdaptive.builder().build())
```

Switching now also removes the budget that would trigger a 400 when you move to Sonnet 5+ or Opus 4.7+.